**Sealed Safety Data storage** errors and **Safety Case and Transcript storage** errors need different handling when a workspace save fails on a single check starting "Another organization's External Storage". This concerns customer-owned Amazon S3 buckets for Enterprise Frontier Safeguards (beta). Under the first setting, pick a new bucket name, with a key and roles of its own, and start again with **Connect storage**. Under the second, contact your Anthropic account team. For a different failed check, fix its cause and save the workspace again.